A startup that reviews patent drafts for clarity wants the strongest Claude model it can simply sign up for. Its engineer saw two new names announced on the same day and does not know which ID goes in the config.

Both launched on June 9, 2026, for different audiences. Claude Fable 5, with model ID `claude-fable-5`, was released as Anthropic's most capable model open to all customers. Claude Mythos 5, with model ID `claude-mythos-5`, launched alongside it for Project Glasswing participants. A startup outside that project would choose Claude Fable 5:

```
model: "claude-fable-5"
```

One condition came with that choice. Claude Fable 5 required 30-day data retention and was not available under zero data retention, so an organization operating under zero data retention could not use it on those terms.